"Decide what data you can share with AI" is a lesson in AI Fluency for Scientists, a beta course on Claude Academy. It has learners sort material into four bins: share it, change it first, ask first, or don't share it. The course presents its own sort as one view, not a rule. The institution's policy and the scientist's agreements decide, and being more cautious than the course is fine.